Preventing injection attacks and keeping transmission safe are the reasons why a Model Context Protocol (MCP) client may not copy a tool argument into an HTTP header unchecked. On the Streamable HTTP transport, arguments that a server annotates with `x-mcp-header` are mirrored into headers named `Mcp-Param-{Name}`, and each value MUST pass through the encoding rules before it is placed there. This requirement is the Value Encoding rule of SEP-2243, created 2026-02-04 and now Final, preserved as a historical record rather than as the current specification.